**Capturing requirements for an unlisted state or country**

An entity may be registered somewhere that has no entry in the built-in table of filing rules, and those details then have to come from the user. Claude is directed to collect the filing type (such as a confirmation statement or annual return), the due-date basis (fixed date, anniversary month or other), the usual fee (approximate, or "unknown"), and the name of the registered or local filing agent. This four-question prompt belongs to the entity-compliance skill in the corporate-legal plugin of Anthropic's claude-for-legal repository.